**For the S3 inventory reports in an Enterprise Frontier Safeguards bucket, can the verify role read them the way maintenance can?**

Only partly. Access to `inventory/` and `safeguards-data/inventory/` in an EFS customer-held bucket is divided three ways.

Writing belongs to the `s3.amazonaws.com` service. The bucket policy statement `S3DeliversInventoryReports` allows its `s3:PutObject` only when `aws:SourceAccount` is the bucket's own account, `aws:SourceArn` is the bucket itself, and the ACL is `bucket-owner-full-control`.

Full reading belongs to the maintenance role, whose `ReadInventoryReports` statement grants `s3:GetObject` on everything in both folders.

Verify gets less. Its `ReadInventoryManifests` statement covers just the `manifest.json` and `manifest.checksum` files, so the other report files are out of its reach.